**Q: My agent has a `lookup_policy` tool, so retrieval only happens after Claude asks for it. Can those passages still be citable search results, or does that require having them before the conversation starts?**

You don't need them up front. In the Claude API, a `search_result` block (a content block that carries text you retrieved yourself) has two valid locations: a user message, or the inside of a tool result. For your agent, run the lookup when Claude calls `lookup_policy`, then return the passages as `search_result` blocks within the tool result. An app that retrieves before calling Claude would put the blocks in the user message next to the question. With the Anthropic Go SDK, cited text is returned on the `Citations` field of each `TextBlock` in the response.